`None` can appear at two depths when Python code reads Claude model features from the Models API. The whole `capabilities` field may be `None`, and even when it holds a typed object, some entries within it may be `None` too. Code using the Anthropic Python SDK should allow for both cases. One entry known to behave this way is `context_management.compact_20260112`:

```python
m = client.models.retrieve("claude-opus-4-8")
caps = m.capabilities
has_entry = caps is not None and caps.context_management.compact_20260112 is not None
```